While trimming a Claude Platform workspace down to the people on one project, you may find that certain members have to stay. The restriction is tied to what those members are in the organization, and it lasts while they keep that role. It applies to two groups: organization billing members and organization admins.